**Runbook: smoke-testing a new MongoDB Atlas key against Voyage AI with `curl`**

Use this procedure to confirm that a fresh credential can produce Voyage AI embeddings, the numeric vectors that represent text for semantic comparison. It needs only a terminal.

**1. Issue the key.** Log in to MongoDB Atlas, or sign up if you have no account. Inside your Atlas project, pick **AI Model APIs** in the navigation bar and press **Create model API key**. Enter a name and confirm with **Create**.

**2. Export it.**

```bash
export VOYAGE_API_KEY="<your model API key>"
```

**3. Confirm the host.** Model API keys from Atlas work with `ai.mongodb.com`. A key scoped to a geography is the exception and uses the endpoint of that geography.

**4. Send two strings** to the Atlas Embedding and Reranking API. The key travels as a bearer token, and the JSON body names the texts, the model and the input type.

```bash
curl https://ai.mongodb.com/v1/embeddings \
  -H "Content-Type: application/json" \
  -H "Authorization: Bearer $VOYAGE_API_KEY" \
  -d '{
    "input": ["Trains leave hourly.", "The museum closes at six."],
    "model": "voyage-4",
    "input_type": "document"
  }'
```

**5. Inspect the JSON that comes back.** Check these fields:

- The top-level `object` is `"list"`, and `model` reads `"voyage-4"`.
- The `data` array holds two entries, with `index` values 0 and 1.
- Each entry has `"object": "embedding"` and an `embedding` list of floating-point numbers.
- `usage.total_tokens` reports the token usage.